Risk scoring and data classification with 95% precision, applied to each Claude Enterprise interaction after analysis through OmniDLP, describe the Cyera integration with the Claude Compliance API. It covers user activity, files, and conversations, and it supports spotting exposed sensitive data and unsanctioned or risky behavior while keeping oversight audit-ready from day one. The way to begin is to contact a Cyera sales rep; the deployment itself takes just minutes.